Omar moved his event-registration assistant to the interactive client of the Claude Agent SDK for Python. He sent a prompt, but nothing appeared on screen, because his code never read the reply.

`ClaudeSDKClient`, the class for bidirectional conversations with Claude Code, separates sending from reading. The pattern has three steps: open the client with `async with`, send the prompt with `await client.query(...)`, and loop over `client.receive_response()` with `async for` to read the response.

```python
import anyio
from claude_agent_sdk import ClaudeAgentOptions, ClaudeSDKClient

options = ClaudeAgentOptions(system_prompt="You are a helpful assistant")

async def main():
    async with ClaudeSDKClient(options=options) as client:
        await client.query("Greet Alice")

        async for msg in client.receive_response():
            print(msg)

anyio.run(main)
```

Settings reach the client through the `options` argument, which takes a `ClaudeAgentOptions` object. Both the send and the loop sit inside the `async with` block.